`memory_store_id` identifies the memory store attached to a deployment's sessions in the Anthropic Terraform provider's `anthropic_beta_deployments` data source. It is a read-only string at `items.resources.memory_store.memory_store_id`, and the ID has this form:

```
memstore_...
```

One condition applies to the store it names: it must belong to the caller's organization and workspace.